**Q: Can I control how Claude's beta Messages API summarizes a conversation during compaction? And if I add instructions, are they appended to the default prompt?**

You can control it, but your text replaces the default rather than being added to it. `BetaSummarizeCompaction` compacts the whole conversation into a signed `compaction` block, and by default it uses the server's own summarization prompt. When `instructions` are given, they take the place of that prompt for that request only. One edge case applies: an `instructions` value that is empty, or that contains only whitespace, counts as absent. Sending `""` or a string of spaces therefore leaves the server's own prompt in use, exactly as if you had not given `instructions` at all.